**`thinking` and `output_config` are sibling objects in the request body**

`thinking` and `output_config` are two separate top-level objects in a Claude Messages API request body. The first holds `type` and `display`, and the second holds `effort`, the setting for thinking depth. This body asks Claude Opus 5.6 for adaptive thinking with a summarized display at high effort:

```json
{
  "model": "claude-opus-5-6",
  "max_tokens": 16000,
  "thinking": {"type": "adaptive", "display": "summarized"},
  "output_config": {"effort": "high"},
  "messages": [{"role": "user", "content": "What is 27 * 453?"}]
}
```